**Q: Where do unverified dates and citations get flagged in a policy-redraft output? Only in the cover memo?**

They are flagged in the redraft text itself as well. The policy-redraft skill, from the regulatory-legal plugin in anthropics/claude-for-legal, has a hard guardrail called "Carry `[verify]` tags through." A `[verify]` tag marks an item that still needs checking. Any effective date, threshold, citation or requirement that came from model knowledge or from an unverified source gets tagged inside the marked-up policy language, "not just in the memo." Someone reading only the proposed policy wording therefore still sees which items have not been verified.